**Set Spend Limit is an upsert**

The Claude API's beta Set Spend Limit method (`POST /v1/organizations/spend_limits`) works as an upsert, a write that either creates a record or replaces an existing one. Its key is the pair (scope, period). When a request names a scope and period that already have a spend limit, the existing limit is overwritten in place. The scope is the member, workspace or organization being capped, and the period is `"daily"`, `"weekly"` or `"monthly"`.